An incident-review tool streams the model's analysis of outage logs to on-call engineers. Its client gives up when no text arrives for a while. That never fired on Claude Sonnet 5.5, but after the switch to Claude Sonnet 5.6, hard cases go quiet at the start and the client abandons them.

The cause is the timing of thinking summaries, which the tool requests with `display: "summarized"`. Claude Sonnet 5.5 streams each summary while the reasoning is under way. Claude Sonnet 5.6 holds each summary until the reasoning has ended, which leaves a wait with no summary text arriving. The rest of the response still streams.

The API reports no error for this difference, so the repair is in the client. The developer updates it to show progress during the wait and to avoid timing out before the summary arrives.